**Does a fallback model have to inherit my `max_tokens`, or can I give it a bigger limit?**

You can set a different one. In server-side fallback, the beta Claude Messages API feature that retries a refused request on another model, an entry in the `fallbacks` list may change settings for its own attempt, and `max_tokens` is one of them. This Python SDK request gives `claude-opus-5-5` a limit of 1024 and its fallback, `claude-opus-5`, a limit of 2048:

```python
client = anthropic.Anthropic()

response = client.beta.messages.create(
    model="claude-opus-5-5",
    max_tokens=1024,
    fallbacks=[{"model": "claude-opus-5", "max_tokens": 2048}],
    messages=[{"role": "user", "content": "Explain stack canaries."}],
    betas=["server-side-fallback-2026-07-01"],
)
```

The list holds at most three entries, each a permitted fallback model of the requested model.